**Who runs the tools, and where the output shows up**

When Claude requests tool calls inside a Claude Agent SDK agent, the SDK executes every requested tool and sends each set of results back to Claude so that it can decide what to do next. An application reading the message stream in Python or TypeScript can see that same output, such as the failures reported by a test command. The tool output arrives as a `UserMessage`.